A self-employed translator in Leeds asks for a quarterly tax estimate. The relevant paths in Anthropic's Small Business plugin are built for US federal tax. The plugin's currency and locale rule tells a country-specific skill to check the stored `Country` first. If it is not the country the path was built for, the skill says so in one line, says what it can still do, and stops the country-specific math. The rule's example wording is:

"The quarterly estimate and 1099 paths are built for US federal tax. Your books are in the UK, so I'll hand your accountant the closed-books packet instead of a US estimate."

Running a US calculation on a non-US business and labelling it an estimate is forbidden. The rule says a wrong tax number with a confident label is the failure it exists to prevent.